**Decision guide: matching an interest to the program at Code with Claude: Extended San Francisco**

Anthropic designs Code with Claude for software developers, engineers and technical leaders building with AI, and tailors sessions to newcomers to Claude as well as experienced builders. At the Extended San Francisco event on May 7, 2026, an attendee's main question pointed toward a particular part of the program.

**If the question was what to build,** the Founder stage fit. Anthropic argued that when anyone can build, a founder's edge lies in knowing what to build and sticking with it. Founders and technical leaders from startups built on Claude were to cover their bets, their judgement calls and the road from prototype to first revenue.

**If the question was how to ship software without a large team,** the Builder stage fit. Anthropic's premise was that a CS degree or an engineering team is no longer needed to ship real software; a problem you understand and the will to solve it are. The stage promised working demos, real code and the techniques behind each.

**If the question was what other companies had to say,** the agenda listed these outside sessions:

- Hex: "Do agents dream of data models?"
- AutonCorp: "Claude and Sol the trophy tomato"
- Descript: "Evals for subjective, stateful agents"
- Fleet AI: "Claude & the self-driving company"
- Clay, Emergent, CFO Silvia (ProCap Financial) and Sequoia Capital: "Building AI-native: What three founders bet on and what they'd change"